**Q: I can't run scripts on this machine. I believe the close packet's PDF summary can still be made without Python. True?**

A: True. The close packet format for the month-end-prep skill in Anthropic's small-business plugin describes three routes to the one-page PDF summary. When a script is being run, it says to use the `xlsxwriter` or `reportlab` Python library. Alternatively, Claude can be instructed to render the content and export it through the Desktop connector's print-to-PDF capability. And if a script isn't available, you can print the PDF yourself from the P&L sheet of the close packet's xlsx workbook. Only the first route calls for a Python library.